**Q: Knowing what to ask for is one thing, but I freeze up on calls with vendors. Does the contract-review example help with what to actually say?**

It does, through a negotiation playbook. In the worked SaaS example for the contract-review skill in Anthropic's Small Business plugin, the playbook is a table with three columns: Flag, Ask and Framing. Flag names the issue, Ask states the requested change, and Framing supplies a line to say to the vendor. The request to raise the liability cap is paired with "We handle client data — we need the liability cap to reflect actual risk." The request for a 15-day period to fix a breach is paired with "We need a chance to fix issues before access is cut off." Rows for the auto-renewal window and the data license complete the table.